Effort tuning often works better than switching Claude models. The effort parameter, which several Claude models support, trades intelligence for speed and cost. Adjusting it begins from the recommended effort level for the model in use. Later changes are based on evals, the tests that measure how the model performs on the application's use case.